**Q: How do I try the Claude apps gateway with Docker Compose?**

Build your own container image around the `claude` binary, then run it alongside Postgres. Substitute your registry and tag:

```yaml
services:
  gateway:
    image: registry.example.com/claude-gateway:<version>
    ports: ["8080:8080"]
    volumes: ["./gateway.yaml:/etc/claude/gateway.yaml:ro"]
    environment:
      OIDC_CLIENT_SECRET: ${OIDC_CLIENT_SECRET}
      GATEWAY_JWT_SECRET: ${GATEWAY_JWT_SECRET}
      GATEWAY_POSTGRES_URL: postgres://gw:pw@postgres/gateway
      AWS_ACCESS_KEY_ID: ${AWS_ACCESS_KEY_ID}
      AWS_SECRET_ACCESS_KEY: ${AWS_SECRET_ACCESS_KEY}
      AWS_SESSION_TOKEN: ${AWS_SESSION_TOKEN}
    depends_on:
      postgres:
        condition: service_healthy
  postgres:
    image: postgres:16-alpine
    environment: { POSTGRES_USER: gw, POSTGRES_PASSWORD: pw, POSTGRES_DB: gateway }
    healthcheck:
      test: ["CMD-SHELL", "pg_isready -U gw"]
      interval: 5s
    volumes: ["pgdata:/var/lib/postgresql/data"]
volumes: { pgdata: }
```

This file mounts the `gateway.yaml` configuration read-only at `/etc/claude/gateway.yaml`, publishes port 8080, and starts the gateway only after Postgres is healthy. The three `AWS_` variables pass your own credentials to the Amazon Bedrock upstream for local testing. In production, omit them and use an instance role.